# Decision guide: adjusting what Claude Code shows you

Start from what you want to change, then check where the key may live. "Any file" covers user (`~/.claude/settings.json`), project (`.claude/settings.json`), local (`.claude/settings.local.json`) and managed settings, the last being what your organization deploys.

| You want to | Key | Where it goes |
| :- | :- | :- |
| Read summaries of Claude's thinking in place of a collapsed stub | `showThinkingSummaries` | Any file |
| Hide the "Cooked for" duration after each response | `showTurnDuration` | Any file |
| Hide spinner tips while Claude works | `spinnerTipsEnabled` | Any file |
| Get a "clear context" option on the plan accept screen | `showClearContextOnPlanAccept` | Any file |
| Hide or collapse a skill with no edit to its SKILL.md | `skillOverrides` | Any file |
| Limit each skill's description length in the skill listing | `skillListingMaxDescChars` | Any file |
| Give the skill listing more or less context | `skillListingBudgetFraction` | Any file |
| See misspelled words underlined in the prompt input | `spellcheck` | User or managed |
| Choose whether desktop notifications preview the conversation | `showNotificationPreviews` | `~/.claude.json` |

The last two rows need extra care. `spellcheck` works with a spell checker that you install yourself, and project and local settings cannot hold it. `showNotificationPreviews` is a global config key, one of a short group that Claude Code keeps in `~/.claude.json` instead of a settings.json file. That path resembles `~/.claude/settings.json`, but the two are different files.